Long chats about wiring and panel layouts pile up in a solar installer's quoting assistant, and its home-made fix simply deletes the oldest messages. The engineer wants real summaries and is picking a model on Claude Platform on AWS, with a Claude Mythos model among the candidates.

On-demand compaction fits the need: the app sends the `compaction` parameter with the `compact-2026-09-04` beta header, and Claude returns a summary block that takes the place of the old messages. On Claude Platform on AWS it is in beta on the Messages API for Claude Fable 5.2, 5.1 and 5; Claude Opus 5.6, 5.5, 5, 4.8, 4.7 and 4.6; Claude Sonnet 5.6, 5.5, 5 and 4.6; and Claude Haiku 5.5.

No Claude Mythos model appears on that platform's list, so the engineer should choose among the listed Fable, Opus, Sonnet and Haiku versions.